Instructions differ from other Claude Tag settings in how a Slack workspace and its channels combine them. For other settings, a value changed on the workspace applies in each channel that has no value of its own. With instructions, a channel's own text is added to the workspace's, so both apply. Workspace and channel values can be changed with the Claude Tag API, in beta for Claude Enterprise organizations only.